An engineering lead writing a planning memo wants to know what the maintainers of the official Model Context Protocol (MCP) SDKs had committed to working on together, and who was driving each effort.

The MCP SDK Working Group's initial charter, dated 2026-04-28, listed three active work items. Support for the 2026-06-30 specification across Tier-1 SDKs was in planning, targeted for 2026 Q3 and championed by per-SDK maintainers. Cross-SDK guidance for stateless transport adoption was in progress, targeted for 2026 Q2 and championed by the WG Leads, the group's leaders. A quarterly tier review, part of the SDK tiering work the group operates, was listed as recurring every quarter, also under the WG Leads. In her memo, she should present these as statuses and target dates from that 2026-04-28 charter.